A user who wants a spreadsheet updated, a document written or a presentation built, and who would like to keep talking while that happens, can make the request out loud to Claude. Claude works on the task as the conversation continues. The feature that allows this is giving Claude tasks in voice mode, which Anthropic introduced as a beta in its December 11, 2026 changelog entry.